Rate limits can meet a scheduled deployment in Claude Managed Agents (beta) at two points. Once a session is running, the session deals with limits on its own underlying API calls. When the limit hits earlier, as the cron trigger tries to create the session, no retry follows, and the next try waits for the following scheduled time. That attempt shows up right away in the deployment's run history as a failed run whose `error.type` is `session_rate_limited_error`.